`display: "titles"` is the setting that lets Claude Opus 5.6 stream thinking titles, which are brief labels describing what the model is working on. An application can render them as progress updates for its users. The titles replace the thinking summary rather than accompanying it. The feature is in beta, and it covers Claude 4 and later models.